**Q: I'm new to the Claude Agent SDK. To get JSON back from my agent, do I really have to write out a big JSON Schema object by hand?**

You don't have to. Structured outputs in the Claude Agent SDK, the feature that returns validated JSON matching a shape you define, work with a schema library. Use Zod in TypeScript or Pydantic in Python. You describe the data with the library, and it produces the JSON Schema for you. The same definition then parses the agent's response into a fully typed object, which gives you autocomplete and type checking across your codebase.

With Zod, request the draft-07 format, because that is the version the SDK validates against:

```typescript
const Company = z.object({ company_name: z.string() });
const schema = z.toJSONSchema(Company, { target: "draft-7" });
```

With Pydantic, call `.model_json_schema()` on your model class.